Noise floor, in the `/claude-api hillclimb` workflow for improving a Claude-powered app against a fixed eval, has a precise definition. It is the half-width of the paired-difference confidence interval on the target metric, taken at the current n × R, where n is the number of cases and R is the number of reps (repeated runs). The figure is computed from the baseline at the rep count that the baseline really ran with.